**Our Go bot posts a chat message whenever it kicks off a Claude Managed Agents session. I'd love to include a clickable trace link. How do I build one?**

You need two pieces: the workspace and the session ID. After `client.Beta.Sessions.New` returns `session` without an error, fill the URL template with `session.ID`:

```go
link := fmt.Sprintf("https://platform.claude.com/workspaces/default/agents/sessions/%s", session.ID)
```

The `default` segment is right only when the API key belongs to the Default workspace. If the key lives in any other workspace, swap `default` for that workspace's ID and leave the rest of the path unchanged. A bot that runs with keys from several workspaces should therefore fill in the workspace segment as a variable too.